The Clinical Trial Initialization Skill is the file `references/00-initialize-intervention.md` inside the clinical-trial-protocol skill of Anthropic's anthropics/healthcare GitHub repository. It opens a new clinical trial protocol. It gathers information about the intervention being studied, which is either a medical device or a drug, and then creates the metadata file that every subsequent step of the protocol workflow uses. The parent skill is a Claude Code skill whose output is a preliminary protocol only, not an official FDA or IRB determination or approval.